Out of the box, OpenTelemetry for Go registers no propagator (the piece that writes trace context into request headers). That default affects Claude API tracing directly. With no propagator, the Anthropic Go SDK omits the header that API spans rely on to join the application's trace. One line, `otel.SetTextMapPropagator(propagation.TraceContext{})`, supplies the propagator, and the SDK then sends that header, named `traceparent`.

```go
otel.SetTextMapPropagator(propagation.TraceContext{})
client := anthropic.NewClient()
```